One approved company can end up with traffic in both of a platform's Claude API workspaces. This happens when the company, an end customer of the platform that Anthropic approved for zero data retention (ZDR), uses Claude internally and serves Claude to customers of its own as well. Requests made for those customers belong in the workspace with 30-day retention. The workspace with ZDR receives just the requests from the company's internal use.